`aws_sigv4` and `oauth2_authorization_code` are examples of `auth.type` values that make a Claude Tag Bundle credential read-only. The Claude Tag API (beta, Claude Enterprise organizations only) can add just four credential types: `bearer`, `basic`, `gcp_service_account_key` and `oauth2_jwt_bearer`. Any credential whose `auth.type` falls outside those four has `read_only` set to `true`. The API can still return it, but an update or delete gets `400` with `credential_read_only`, and people manage it in claude.ai.